**Q: I inherited a self-hosted Claude Managed Agents cluster and don't know what the server Deployment is called. How do I find it and stop it for the upgrade?**

Look it up by label and store the name in `$server`:

```bash
server=$(kubectl -n cma-server get deployment -l anthropic.com/role=server -o jsonpath='{.items[*].metadata.name}')
echo "$server"
```

If nothing prints, confirm that `kubectl` is pointed at the right cluster.

Stopping the servers is the last step of shutting down the old release on Kubernetes. Do it only after sessions have finished and the dispatcher (which manages sandboxes) and sandbox pods are stopped:

```bash
kubectl -n cma-server scale deployment/$server --replicas=0
kubectl -n cma-server wait --for=delete pod -l anthropic.com/role=server --timeout=90s
```

The second command waits up to 90 seconds for the server pods to be deleted.